**Getting a new labor rate into future quotes**

To have a rate applied to all quotes after the current one, it is saved through "update our labour rate" in the `onboarding` skill of Claude for Manufacturing, which stores it along with a name and a date. Typing the figure during a quoting run does not work. In that situation the plugin's `quote-build` skill directs Claude to leave the figure unused, state that it is not on file, refrain from echoing it, and point to the `onboarding` route.